Suppose a Claude Code subagent (a specialized assistant that Claude delegates a task to) has just reviewed your authentication module, and you want that same worker to move on to related code. Invoking it again won't do this, because every invocation starts a separate instance. The way to continue earlier work is called resuming, and you request it from Claude in plain words, such as "Resume that subagent and have it analyze the authorization logic."